# Consultant's reply: a client running Claude on Azure and Amazon Bedrock

**Client's message (December 2026).** "We call Claude Opus 4.5 on Microsoft Foundry from one Azure subscription and may add a second one in February. We also use Claude Opus 4.5 and Claude Sonnet 4.5 on Amazon Bedrock. What is our deadline?"

**Reply.** You have several deadlines, because retirement, the point at which requests to a model fail, depends on who operates the platform.

*Microsoft Foundry* is operated by Anthropic. The notice of November 23, 2026 gave Claude Opus 4.5 a retirement date of January 22, 2027 on the Claude API, Claude Platform on AWS and Claude Models on Google Cloud (Anthropic managed). Foundry received the only exception, and it is decided per Azure subscription. Your existing subscription has sent requests to the model before January 22, 2027, so its date is February 22, 2027. A subscription with no such requests keeps January 22, 2027, which means one first used in February gets no extra time.

*Amazon Bedrock* is partner-operated, as is Claude Models on Google Cloud (Google managed). Neither January 22 nor February 22 was announced for those platforms, which choose their own Claude Opus 4.5 dates. Take care not to confuse Amazon Bedrock with Claude Platform on AWS, which follows Anthropic's date.

*Claude Sonnet 4.5* shows how far schedules can diverge. Anthropic deprecated it on September 30, 2026 and retired it on Anthropic-operated platforms on November 30, 2026, under both `claude-sonnet-4-5-20250929` and the dateless `claude-sonnet-4-5`. On Amazon Bedrock (`bedrock-runtime`) it stayed available as a deprecated model, which means functional but no longer recommended. Deprecated models are likely to be less reliable than active ones.